Guessing a getter name from the usual `GetMeeting[Feature]Controller()` shape fails for a few features of the Zoom Windows Meeting SDK. Phone dial-in is served by `GetMeetingPhoneHelper()`, and H.323 support by `GetH323Helper()`. Annotations come from `GetAnnotationController()`, and UI controls from `GetUIController()`. These names are given in the architecture guide of the Zoom plugin in Anthropic's knowledge-work-plugins repository, whose list is dated to SDK v6.7.2.